Amara is designing an internal dashboard that shows what each agent session has attached to it. She wants one icon for each kind of attachment and asks the backend developer how many kinds she has to draw.

The answer is three. In the Claude API beta, the type `BetaManagedAgentsSessionResource` describes a resource on a Managed Agents session, and it is a union, meaning that a value is one of several listed types:

```
BetaManagedAgentsSessionResource = BetaManagedAgentsGitHubRepositoryResource or BetaManagedAgentsFileResource or BetaManagedAgentsMemoryStoreResource
```

`BetaManagedAgentsGitHubRepositoryResource` represents a GitHub repository, `BetaManagedAgentsFileResource` represents a file, and `BetaManagedAgentsMemoryStoreResource` represents a memory store. Amara draws a repository icon, a file icon and a memory store icon, and the developer maps each member of the union to one of them.